Omar, a mobile developer, rates a coding session when a short survey appears, then answers Yes when asked to share the transcript. Later he notices a new file in a hidden folder of his home directory and wonders whether the upload failed.

Nothing failed. Omar's Claude Code CLI is signed in to Claude apps gateway, his company's own service between the CLI and its model provider. While signed in to a gateway, the CLI disables the Anthropic-bound rating upload together with the analytics streams, so his survey rating wasn't sent to Anthropic. Choosing Yes on the survey's transcript-share prompt writes a local file instead of uploading to Anthropic. The file lands under:

```
~/.claude/feedback-bundles/
```

To see what the prompt saved, Omar opens that directory on his own machine.